`piiMask` is the Zoom Cobrowse SDK setting for privacy masking, which hides sensitive fields from agents. As shown in the zoom-cobrowse-sdk skill of the partner-built Zoom plugin (anthropics/knowledge-work-plugins), it holds three keys. `maskType: "custom_input"` masks specific fields, `maskCssSelectors` takes CSS selectors, and `maskHTMLAttributes` takes HTML attributes.

```javascript
const settings = {
  piiMask: {
    maskType: "custom_input",           // Mask specific fields
    maskCssSelectors: ".pii-mask, #ssn", // CSS selectors
    maskHTMLAttributes: "data-sensitive=true" // HTML attributes
  }
};
```